Before going on leave, an engineer at an animation shop writes handover notes for the agent that sorts render jobs on the studio's own machines. She half remembers that running things yourself earns an exemption, and her draft says self-hosting lifts both data-handling restrictions.

The draft stretches the exception too far. Her agent uses Claude Managed Agents, which is in beta behind the `managed-agents-2026-04-01` header, and its two statuses are worded differently. For zero data retention (ZDR), the feature is not eligible, except for self-hosted Managed Agents under Legacy ZDR. For HIPAA, the US health-information law, the feature is not eligible, and this applies to all Managed Agents sub-features, with no self-hosting exception stated.

She splits the sentence in two. The ZDR line keeps both conditions, self-hosted and under Legacy ZDR, while the HIPAA line reads "not eligible" with nothing attached.